A cleanup job receives `vault.deleted` from Claude Managed Agents, removes its local record, and then gets `vault.archived` for the same vault. Treating the second message as newer would bring a deleted vault back as archived. Sessions have a similar case, in which `session.status_idled` lands before `session.outcome_evaluation_ended`. Handlers should take state from the fetched resource, except that a deletion event leaves no object to fetch and counts as final. The cause is that these webhooks carry no ordering guarantee.